A wait of up to 2 seconds on the opening turn was removed in Claude Code 2.1.274. The wait had been for MCP (Model Context Protocol) servers that were still connecting and whose tools are deferred by tool search. Such tools now become available on a later turn. This startup improvement applies to sessions run with the flag `--input-format stream-json`.